**Questions and answers: seeing how the Claude Code team uses Claude Code**

*Where can someone watch the Claude Code team's own use of Claude Code?*
One place is a recorded session from Code w/ Claude 2026, which was built around exactly that question.

*What is the session called?*
The title is "Live coding session with Boris Cherny and Jarred Sumner."

*Who are the two people named in the title?*
Jarred Sumner is the creator of Bun. Boris Cherny was billed for the session as Head of Claude Code.

*What did they do during the session?*
The pair livestreamed together and showed their everyday workflows, meaning the routines that they follow in ordinary work.

*Did Cherny and Sumner present separately?*
No. The livestream was shared, and the head of Claude Code and the creator of Bun went through their workflows in the same session.

*Can someone who missed the livestream still see it?*
Yes. The Code w/ Claude 2026 session was recorded, and its page on claude.com carries a "Watch recording" option for viewing it after the event.